`docker-compose.yaml` has to pass two rules before a Claude Enterprise MCP tunnel on a single Docker Compose host can take a no-gap change, in which a second Compose project starts before the first stops. First, the only services allowed are `setup`, `mcp-proxy` and `tunnel-client`. Second, the file can't have a `name`, `networks`, `ports`, `container_name` or a named volume. These are two of the method's four conditions, and a file that breaks either one sends you to the deployment with a gap.